Luis develops a dashboard for a hotel group. He wants managers to see why Claude wrote a given SQL query, yet his code needs the bare query so that it can run it. A reply that mixes explanation and SQL in one block of text serves neither purpose.

The chain-of-thought prompt in the Claude Cookbook guide "Text to SQL with Claude" (September 23, 2024) keeps them apart. Chain-of-thought prompting has Claude work through a problem in steps. The Python function `generate_prompt_with_cot(schema, query)` supplies the schema, examples and question, and ends like this:

```
<query>
{query}
</query>
Within <thought_process> tags, explain your thought process for creating the SQL query.
Then, within <sql> tags, provide your output SQL query.
```

The reasoning comes back in `<thought_process>` tags and the final query in `<sql>` tags. Luis can display the first and extract the second from the reply text with `result.split("<sql>")[1].split("</sql>")[0].strip()`.